**Q: First week with Claude Managed Agents. What fields make up a research assistant that can spawn copies of itself, and what would I write under `description`?**

Six arguments to the beta call `client.beta.agents.create` in Python: `name`, `description`, `model`, `system`, `tools` and `multiagent`. Use the description to state what the agent does and what a spawned copy is for.

```python
agent = client.beta.agents.create(
    name="Research assistant",
    description="Researches a question end to end. A copy can be spawned to own one well-scoped sub-question.",
    model="claude-opus-5-6",
    system="You are a research assistant. When a request splits into independent sub-questions, delegate each to a copy of yourself, one self-contained task per copy, then verify and combine their reports. When a request needs dozens of sources read, start a workflow run that reads them in parallel and combines the findings.",
    tools=[{"type": "agent_toolset_20260401",
            "default_config": {"permission_policy": {"type": "auto"}},
            "configs": [{"name": n, "enabled": True} for n in ("web_fetch", "web_search")]}],
    multiagent={"type": "multiagent_20261001",
                "subagents": {"type": "enabled", "predefined_agents": [{"type": "self"}]},
                "workflows": {"type": "enabled"}},
)
```

The `{"type": "self"}` entry permits the copies. They share the model, prompt and tools but cannot delegate further.